A founder with a twelve-person team keeps watching rival young companies release features faster than their headcount should allow, and she wants to know what habits sit behind that pace. One published account is "The Claude Code guide for startups," written by Michael Segner and dated August 20, 2026. It presented five operating principles for how fast-growing startups use Claude Code, an agentic coding tool, to ship.

The guide is relevant to her question because it was built from the practice of working companies. Its principles were drawn from interviews with more than a dozen startups about how they use agentic coding tools to build products and scale. It said those startups were "shipping like organizations ten times their size." She can begin with the first two principles, "Everyone ships" and "Automate the tedium," and compare each with how her own team works.